Quiet hours in Claude, which add light friction during time set aside for something else, are set by day and time. In Claude on the web or Claude Desktop, go to Settings > Wellbeing (Settings > Time and focus in the older Settings layout). Under Quiet hours, click the days of the week they should apply, then choose the start and end times for those days. Quiet hours are in beta on the Free, Pro, Max, and Ultra plans.